# Questions about the Claude Code terminal in version 2.1.354

Each answer describes Claude Code 2.1.354, released December 21, 2026.

**Can I change effort from the keyboard?**
Yes. Shift+Up/Down was added for setting effort; in Apple Terminal the keys are Ctrl+X followed by = or -. On clouds the shortcut covered the newest models only. It was not available on the Claude apps gateway, nor on the Claude API with telemetry off.

**Why do wide tables scroll sideways?**
Fullscreen gained horizontal mouse scrolling for wide tables and code blocks, except on third-party providers. Set `CLAUDE_CODE_HORIZONTAL_SCROLL=0` to have them wrap.

**Why does a colleague see image thumbnails when I don't?**
Thumbnails in the fullscreen transcript arrived for iTerm2 3.7.9 and later. They were excluded inside tmux and on third-party providers.

**What does the notice on resume mean?**
It appears when you resume a conversation in a terminal while the desktop app or another terminal still has it open. The two copies can't see each other's work.

**Does `/rewind` change my permission mode?**
Picking a prompt from before a resume or a `/branch` was changed to keep the mode you are currently in. One exception remained: choosing a plan mode prompt still turns plan mode on.

**Why am I warned about `MEMORY.md` at start-up?**
Auto memory loads that file only up to a limit of 200 lines or 25KB. The release added a start-up warning for a file over the limit, along with a line in `/status`.